**The Celayix plugin has a bunch of separate tools. I take it each one needs its own login?**

No, a single authentication covers them. With the Celayix plugin from the Claude marketplace, you authenticate once using a Celayix MCP token, the credential for the hosted Celayix MCP server that the plugin connects to. You generate that token via the Celayix Token API. After that, sessions are generated automatically, and no per-tool login is required. In practice, you can ask about shifts, which is served by a tool such as `read_shifts`, and then ask about employees through `read_employees` without signing in again between the two questions.